A reorder line from the inventory-planner skill in Anthropic's small-business plugin carries two labeled sales rates when an item is running hot, meaning its 7-day rate is above its 28-day rate. The run-out is calculated on the fast rate, because being late loses the sale. The order is sized on the slower 28-day rate, because a one-week spike is not a reason to buy a pallet. An owner who thinks the spike is real can say so, and the order is resized in one step.